**Claude Code ignoring our org default model, and some devs lost models from the picker. Fix?**

Check the Claude Code CLI version first. Members on versions earlier than 2.1.199 don't pick up the default model that a Claude Enterprise organization sets.

The missing models point to a bug in versions 2.1.196 through 2.1.198. On those releases, setting a specific model as the organization default caused the other enabled models to disappear from the model picker, both in the CLI and in the VS Code extension.

One update handles both symptoms: have the affected developers move to Claude Code 2.1.199 or later.